**What the Triple Whale plugin lets users do**

Triple Whale's plugin for Claude supports several kinds of analysis, according to its marketplace listing. Users can pull KPIs (key performance indicators), compare channels, break down performance, and understand what changed and what is driving results. The listing says all of this happens without the user writing SQL, the language used to query databases, and without switching between dashboards.